For a design review, an engineer sketches the traffic of a code repair bot built on `claude-opus-5-6`. Its `run_tests` tool needs 4 minutes, and her draft shows the application checking in with the API every 30 seconds.

Async tools on the Claude Messages API, which let a slow call's result be sent later, need three requests for this conversation:

1. The application adds the user's task to `messages`, and Claude calls `run_tests`.
2. Right away, it adds a `tool_result` for `run_tests` with `status: "running"`. Claude says the tests are running and calls `wait`, the wait tool declared in `tools`.
3. When the tests finish 4 minutes later, it adds a result for `wait` and a second result for `run_tests` with the outcome. Claude reports which test failed.

No request is open between the second and third. The second response can differ: Claude may call other tools or end its turn.